**Logging a call's outcome in the Common Room plugin**

After a call, the call-prep skill of the partner-built Common Room plugin (anthropics/knowledge-work-plugins on GitHub) can log what came out of it. The material comes from one of two places. With no connected tool for the purpose, the seller is asked to provide notes. Otherwise the skill works from the call's transcript and analysis, supplied through the optional connector that plugin files call `~~conversation intelligence`.